A marketing director at a regional bank has a board meeting next week. One board member has asked how easily the bank is found online, how favorably it is described, and where it places against others. The director needs figures for ordinary search engines and for the newer AI ones.

The Conductor MCP server, a plugin listed in the Claude marketplace on claude.com, covers that request. According to its listing, it retrieves proprietary performance metrics on three aspects of a brand: visibility, sentiment and rankings. Those three match the board member's questions about being found, being described and being placed. The listing says the metrics cover both traditional search engines and AI search engines, so the director can draw on one server for both kinds. He adds it through the "Add to Claude" link on the Conductor page and asks about the bank's brand.